**Case bucket and Transcript: a fallback for unreadable flagged messages**

A Case bucket, if the workspace has one, is where to look for a flagged message's Transcript when the Safety Cases API still won't let you read the message. The Safety Case file records the Transcript's location in `transcripts[].object_key`. Where no Transcript exists, your own logs take its place. Whichever route you use, respond to the Safety Case within its 7 days.